Commit messages from a Claude Code self-hosted environment (a public beta for Team and Enterprise plans) may close with a `Claude-Session: <url>` line, because Claude Code instructs Claude to add one. Dropping the runner's `--configure-git` flag doesn't remove that instruction, since it applies with or without the flag. The switch lives in `~/.claude/settings.json` on the runner host, and you restart the runner after editing it. The value to change there is `attribution.sessionUrl`, which you set to `false`.